**Q: Got a 400 from the environment work stats call on the Claude API. How do I find out which error it is?**

Look at `error.details.error_code` in the response body. The beta Get Queue Statistics endpoint, `GET /v1/environments/{environment_id}/work/stats`, lists two specific error codes, and both arrive with HTTP status 400:

- `claude_code_key_creator_not_member`
- `organization_on_hold`

Since the status is identical for the two, the status code alone won't separate them, and your handler should branch on the `error_code` value. These are in addition to the general HTTP errors that any Claude API method can return, so keep a fallback path for failures that carry neither code.